A designer's personal Claude account is about to close, and he plans to do nothing because a copy of his data will be emailed to him. That plan is risky. The export that Anthropic emails when a personal Claude account closes may be missing some newer chats or their messages, and it cannot be repeated. He should run his own data export before the account closes, from Settings > Privacy > "Export data" on the Claude web app or Claude Desktop.

If he ends up depending on the closure email and its link has expired or won't open, he should contact Support soon. Once the account's data is deleted, the export can't be sent again. An owner of his organization may need to reach out to Support for him.